**Decision guide: checking whether the Honeycomb connector fits a task in Claude**

The Honeycomb connector is an entry in the Claude marketplace that lets Claude query and explore observability data and SLOs (service level objectives). Three questions help in matching it to a task.

**Where is the data kept?** The connector works on data in a user's honeycomb.io account, so the first check is whether the data in question is held there.

**Where did the data come from?** OpenTelemetry is the one origin that the marketplace listing names, but it is not the only one. The listing describes data "from OpenTelemetry or dozens of other sources in your honeycomb.io account."

**Does a tool name mention the thing being examined?** The connector supplies 13 tools, arranged below by the subject that appears in each name.

| Subject in the name | Tools |
|---|---|
| Environments | `list_environments`, `get_environment` |
| Datasets | `list_datasets`, `get_dataset`, `get_dataset_columns` |
| Columns | `get_dataset_columns`, `search_columns` |
| Queries | `run_unsaved_query`, `get_query_history` |
| SLOs | `get_slos` |
| Traces | `get_trace` |
| Triggers | `get_triggers` |
| Team | `get_team_info` |
| Feedback | `feedback` |

One tool, `get_dataset_columns`, occupies two rows because its name mentions both datasets and columns. The table therefore holds 14 entries for 13 distinct tools.

A user who decides to use the Honeycomb connector can follow the "Add to Claude" link on its marketplace listing.